A sales enablement lead is refreshing a one-page brochure that already says "Enterprise-grade security" and "HIPAA compliant". He assumes these are just reassuring words and asks whether anyone needs to check them.

The marketing-claims-review skill in the product-legal plugin of Anthropic's claude-for-legal repository places both phrases among specific factual claims, the measurable statements that a reasonable person might rely on. For "Enterprise-grade security", the skill asks what the phrase means, offering SOC 2 as one possibility, and says to spell it out or it is a promise. For "HIPAA compliant", it looks for two things: that a BAA (business associate agreement) is available, and that the product is actually configured for it. The skill describes this phrase as a contractual promise, so the brochure line needs both conditions behind it.